Count the installs before you retire any cluster or host behind a Claude Enterprise MCP tunnel, since the count picks the procedure. If only one deployment of the tunnel stack is left, the right task is removing the tunnel. If at least one other will stay, and you want the tunnel and its connectors to survive, follow the steps for removing one cluster or host.